`Remove-Item -Recurse -Force "$env:USERPROFILE\.claude\downloads"` deletes the downloads folder that Claude Code's PowerShell installer writes to on Windows. It is part of the fix for the install error `The process cannot access the file`. Before running it, close any other PowerShell windows that are running the installer and wait until antivirus scans release the file. Then delete the folder and install again:

```powershell
Remove-Item -Recurse -Force "$env:USERPROFILE\.claude\downloads"
irm https://claude.ai/install.ps1 | iex
```